**When a workspace cannot decrypt a custom skill**

A request may name a custom skill that is stored under an encryption key state which the workspace cannot currently decrypt. The Claude platform's Skills API has a specific error for that situation. It comes with HTTP status 409, and the error code that identifies it is `skill_read_blocked_undecryptable`.

```
error_code: "skill_read_blocked_undecryptable"
```